A Zero Data Retention arrangement held by an existing Anthropic organization does not carry over to Claude Models on Google Cloud (Anthropic managed). Setup of that platform creates a new Anthropic organization, separate from the company's earlier ones. Restricted betas follow a similar rule: when a beta is limited to selected organizations, the new organization needs the same access granted before it can use that beta.